A program manager has approval to connect an AI agent to a dozen company systems and is unsure what groundwork should come before the switch is flipped.

Cyera's preparation for Claude Cowork, described in Anthropic's case study, offers a sequence. Before rollout, the team ran data-mapping exercises that settled three questions: which systems Claude would connect to, which of them contained production data, and how Cyera would maintain observability. The team also went system by system to the people responsible. "We had to do a lot of work with the system and business owners for each system we connected to in order to understand what people wanted to use it for, what type of data they needed, and how Claude could access it," said Joe Tustin, Principal Technologist for Applied AI. "So that was a huge unlock."